**Version, beta and workspace values when pausing a deployment**

The values `2026-10-21` and `managed-agents-2026-04-01` appear on every example request that pauses a Claude Managed Agents deployment. The first is sent in the `anthropic-version` header, which takes a string. The second goes in `anthropic-beta`, which takes an array of beta names. A workspace ID can travel as a string in `anthropic-workspace-id`. Each of these three headers is optional on the Claude API's beta Pause Deployment endpoint.